**Q: What should I have ready before starting a review with the termination-review skill in Anthropic's employment-legal plugin? And why would it want the employee's age?**

Step 1 of the skill gathers seven basic facts:

- the employee's name, or role if you are staying abstract
- the jurisdiction where they work
- the reason: performance, misconduct, RIF (reduction in force) or position elimination
- how long they have been employed
- their age
- whether other employees are being terminated in the same decisional unit or program
- the planned termination date

Age is collected because it is relevant to release requirements under older-worker protections. The question about other employees in the same decisional unit or program matters for group-termination release rules.